# Crawling a Site for the seo-ai-visibility Audit

Anthropic's Small Business plugin, kept in the GitHub repository anthropics/knowledge-work-plugins, contains a skill called seo-ai-visibility. One of its reference files is an audit checklist for judging how visible a website is to search engines and AI assistants. No connector is needed. The audit works on any public website by fetching the pages, reading the HTML and recording what is there.

The crawl covers two kinds of target. The first is ordinary pages: the homepage, every service or category page, location pages, the contact and about pages, and recent items from the blog or resources area. Location pages are included because local search depends on their existing and being distinct from one another. The second kind is three files at fixed paths. `/robots.txt` holds crawler rules, including rules for AI crawlers. `/sitemap.xml` shows whether pages are discoverable at all. `/llms.txt` is, according to the checklist, usually absent, and that absence counts as a finding.

Failed fetches are recorded too. Claude is told to name anything unreachable, and a 404 on a page linked from the main menu is a finding in its own right.

Four technical checks then test whether crawlers can reach and read the site. The robots rules pass when no blanket disallow shuts out search or AI crawlers by accident. The sitemap passes when it is present, current, lists real URLs and is referenced in robots.txt. The rendering check passes when the main content appears in the raw HTML response without JavaScript. Canonical tags, which declare a page's preferred URL, pass when each page has one and it points at that same page, unless pages are being consolidated deliberately.